**Does an inlined file arrive as text or as base64?**

That depends on the file unless you say otherwise. When the `ant` CLI pulls a local file into a Claude API request field through a quoted `@` path, it works out the file's type and applies base64 to binary content without being asked. You can take the decision away from the detection step. To guarantee that the contents are sent as plain text, begin the reference with `@file://`. To guarantee base64 regardless of type, begin it with `@data://`.